A bundle in Claude Tag groups access such as credentials, but it provides no isolation of its own. What isolates a credential is the place where the access applies. Take a bundle holding finance credentials: applied only to one private Slack channel, it leaves sessions in every other channel running as if that credential doesn't exist. Applied to a workspace or to all of Slack, that same bundle hands its access to every channel beneath that level.